# True or false: five beliefs about managing WIF through the API

Workload Identity Federation (WIF) on Claude Platform has three resource types: service accounts (non-human identities), federation issuers (registered OIDC identity providers), and federation rules (bindings from an issuer to a service account). Test these statements about their Admin API endpoints.

**"My Admin API key can at least list service accounts."** False. The service-account, issuer and rule endpoints refuse Admin API keys for reads as well as writes. They take an OAuth token carrying `org:admin`.

**"A federated token may send `organization_role` as `admin` if the account is already an admin."** False. A federated token, which acts as a service account, can never set that value, whether the account is new, existing, or already `admin`. Use an interactive token from your own login, or the Claude Console. Inviting, changing and removing organization admins is likewise closed to federated tokens.

**"An `org:admin` rule can point at a `developer` service account."** False. When a rule's `oauth_scope` is `org:admin`, its target must have the `admin` organization role.

**"An issuer and a rule can both be called `github-actions`."** True. Names must be unique within the organization for each resource type, not across types. They must also be 1 to 255 characters and match `^[a-z0-9-]+$`, which allows lowercase letters, digits and hyphens.

**"Archiving the same resource twice causes an error."** False. Archiving is an idempotent soft delete, and the second call succeeds. The error to plan for is different: archiving an issuer or service account that a live rule still references returns `400`, so the rule has to be archived first.